**Resuming a Claude Code conversation while an MCP server is still connecting**

Resuming a conversation whose tools load into the prefix (the start of the request that the prompt cache matches) can send the first request before one of its MCP servers has connected. Claude Code handles this with the transcript. If the transcript recorded that server's tool definitions, the first request includes them as recorded. When the server later finishes connecting with the same tools, the tool list doesn't change.